Identifiers that begin with `anthropic.` and `option.` in a Go program that calls Claude come from two import paths in one module. Consider this line:

```go
client := anthropic.NewClient(option.WithAPIKey("my-anthropic-api-key"))
```

The `anthropic` name belongs to `github.com/anthropics/anthropic-sdk-go/v2`, and the `option` name belongs to `github.com/anthropics/anthropic-sdk-go/v2/option`. The module is the Anthropic Go SDK for the Claude API. Running `go get github.com/anthropics/anthropic-sdk-go/v2` adds it to a project, with the trailing `/v2` included.